**Q: Which webhooks does the Claude Code app listen to on GitHub Enterprise Server? Need the exact names.**

An app created by Claude Code's guided setup for GitHub Enterprise Server (GHES), available on Team and Enterprise plans, subscribes to eleven webhook events:

```text
pull_request
issue_comment
pull_request_review_comment
pull_request_review
pull_request_review_thread
push
check_run
check_suite
status
merge_group
release
```

Together with the app's permissions, these events cover cloud sessions, Code Review, Claude Security, and plugin marketplaces. One exception applies to `merge_group`: when a GHES instance doesn't offer that event or the Merge queues permission, you create the app through the manual setup and leave both out.